A handler that infers a restriction or ban from the sequence of incoming webhooks can reach the wrong conclusion, because events may be delayed or reordered. Fetch the profile with `GET /v1/user_profiles/{id}` and trust what it shows now. That's safe by design: an event follows the update to the profile, so the result is at least as recent as the change announced. This applies to user profile events in the Claude API's organization webhooks beta, which Anthropic doesn't send because delivery isn't live.